Claude Marketplace is where Claude Platform customers can look for third-party platforms that let them pay for Claude API usage without sharing a key, and the link itself is started from any supported platform. Platforms wanting to offer the option create an app in Console, then follow the steps in the docs. Those are the getting-started paths for linked billing, in beta on the Claude Platform.